The LawVu listing in the Claude marketplace connects Claude to the operational data that an in-house legal team relies on every day. According to LawVu, a user can search for and retrieve matters and contracts in natural language, generate status summaries and reports, and get answers grounded in the team's internal legal knowledge base. All of this happens without leaving Claude.